Claude Fable 5.1 is a model on the Claude API whose usual habit with tools is to call them in parallel. A parallel tool call is one of several calls that the model places in a single response, without waiting a turn between them. The behavior is dependable when the request itself lists what to fetch: if a user names several items, Claude Fable 5.1 requests them together. The known exception is coding and computer-use loops, where the next independent calls are only implied by the task.